Two questions settle the credential for a Swift app that uses Claude through Apple's Foundation Models framework: is this build going to users, and do you run a server? A release with no server uses `.appAttest`, and a release that routes traffic through your own server uses `.proxied`. A build that stays in development can use `.apiKey`, which must not ship, since a bundled key is extractable by anyone. The beta Claude for Foundation Models package takes your answer in the `auth:` argument of `ClaudeLanguageModel`.

```swift
// Development builds only
ClaudeLanguageModel(name: .sonnet5, auth: .apiKey("YOUR_API_KEY"))
```